**Practice set: diagnosing MCP tunnel connections in Claude Enterprise**

An MCP tunnel stack includes a tunnel client and a proxy, each with its own log. Work out the cause and fix for each case, then compare. For a research preview tunnel, the answers hold only on release 3.0.0 or later.

**Case 1.** An operator reads a tunnel client's log with `--since` and sees only `relay authenticated`, repeated.

*Answer.* Repetition of that line is how a client behaves while it waits after being refused at the capacity limit. The confirming line, `relay reports this tunnel at capacity`, appears only in about the first minute, so the log has to be read without `--since`.

**Case 2.** On Helm, the capacity line is found, but it is old and comes from a pod showing `2/2` under `READY`.

*Answer.* No action is needed.

**Case 3.** A member starts the connector sign-in and is redirected to a tunnel address that doesn't load.

*Answer.* The browser needs a sign-in URL within its reach. With a Tunnel OAuth configuration, **Authorization endpoint** is set to that URL.

**Case 4.** The member signs in without trouble, yet the connector never connects.

*Answer.* The likely culprit is a token endpoint that Claude can't reach, so the token exchange should travel through the tunnel. Route the authorization server through it, and have an Owner enter the route's tunnel hostname in the Tunnel OAuth configuration's **Token endpoint** and any **Registration endpoint**. The fix is confirmed when, during a sign-in, the proxy's log shows the token request arriving and the authorization server answering. Members have to connect again afterward.